**Approval-gated payment tools and the payments block**

An approval-gated payment tool, meaning one that waits for a person's approval before money moves, clashes with Anthropic's "Payments, account numbers, and financial records" system prompt block when it is a Claude agent's only payment tool. The person sees the request only after Claude calls the tool, yet the block tells Claude not to call it. There are two fixes. Add a separate tool that requests or queues the payment. Or configure the agent as one meant to send payments: omit the sentences starting `Never initiate` and `Prepare the payment request`, and have a person approve each payment call.